Sorting a week's worth of security findings, ranking what matters among them and assigning who fixes each is the work of triage that participants practice with Claude in one Anthropic and Tenex session. The week is meant to be realistic, but every piece of practice data in it is fictional. This exercise forms the hands-on part of the Cyber 101 virtual workshop for security leaders.